**I'm new to equity research and assumed the first step of Anthropic's initiating-coverage skill gives me a short company brief, maybe a page or two. Is that what comes back?**

It's much longer than that. Task 1 of the initiating-coverage skill, in the equity-research plugin of Anthropic's financial-services repository, specifies a Company Research Document of 6,000-8,000 words, written in full and not summarized. The document opens with a company overview and history and includes management bios of 300-400 words each for 3-4 executives. It analyzes products and services, gives an industry overview, and examines 5-10 competitors. TAM sizing, an estimate of the total addressable market, is also required. Finally, a risk assessment covers 8-12 risks across 4 categories.